**Can a Claude Tag allow rule use null ports to mean "any port"?**

Not an allow rule. In the Claude API's beta Update Bundle Domain request, `match.ports` holds port numbers, and null does stand for every port. However, `ports` cannot be null when the Bundle Domain (the Bundle's network rule) is an allow, meaning its `action` is `{"type": "allow"}`. An allow rule needs actual numbers:

```json
{
  "match": {
    "ports": [443]
  }
}
```

Keep this in mind when you turn a block rule into an allow rule. A change of `action` must send `ports` along with `methods` and `path_patterns`, and in that request `ports` has to be a list of numbers. The list you send is the whole list.